When a React component shown in the chat of the anthropics/claude-agent-sdk-demos email agent triggers an action, the server needs to hear about it. The demo's UI State and Components Specification, which is a design spec and not proof of implemented behavior, has the client send a WebSocket message with an instance ID, an action ID, the parameters and a session ID. That message type is `component_action`, expressed below in TypeScript notation:

```typescript
{ type: 'component_action', instanceId: string, actionId: string, params: Record<string, unknown>, sessionId: string }
```